An operations analyst at a logistics firm wants a report limited to the Claude activity that happens in Slack, and she needs to know which value picks it out.

In the Claude API's beta organization Analytics reference, the type `BetaAnalyticsProductFilter` lists the publicly documented product surfaces. It has 10 values, among them `"chat"`, `"chat_cowork_unified"` and `"claude-tag"`. The value she needs is `claude-tag`, which stands for Claude Tag, the Claude product in Slack.

The spelling matters. In `BetaAnalyticsProductFilter` the value is written with a hyphen, `claude-tag`. A separate type in the same Analytics API, `BetaAnalyticsUsageCostProductFilter`, writes Claude Tag with an underscore, `claude_tag`. She should use the hyphenated form wherever the type is `BetaAnalyticsProductFilter`.